**Can I work with my Mixpanel data from inside Claude?**

Yes. The Claude marketplace on claude.com lists a Mixpanel connector, and its listing sums up its purpose as "Analyze, query, and manage your Mixpanel data." You query and analyze the data directly in Claude. The management side matters too: the connector's tools are not limited to fetching information. Alongside retrieval tools such as Get-Events and Get-Report, it includes Run-Query for queries and tools such as Edit-Event, Create-Tag and Create-Dashboard for making changes. The marketplace page has an "Add to Claude" button for the connector.